**Decks and designs: do they open in the VM? Where are they saved?**

They don't open in the virtual machine. On Claude for Government, the designs and decks users make with Design and Slides open on the user's device, outside the sandbox (the local virtual machine where Chat and Cowork run shell commands and model-written code). Claude Desktop stores them in the application data directory:

- Windows: `%LOCALAPPDATA%\Claude-3p`
- macOS: `~/Library/Application Support/Claude-3p`
- Linux: `~/.config/Claude-3p`

That directory is fixed for each user and cannot be moved. It is also where conversation content and projects are kept.